**Question:** Can I paste the MCP tunnel CA replacement commands (Claude Enterprise) as written? We have a Helm install named `tools-gw` and a separate Compose host.

**Answer:** Not for the Helm install. Unless a step says otherwise, the Helm commands for replacing the certificate authority (CA) assume `values.yaml` and the name `mcp-tunnel`. An install with another name uses that name in place of `mcp-tunnel` in every step and command, including those on linked pages. For yours:

```bash
kubectl -n tools-gw rollout status deployment/tools-gw
```

Docker Compose commands run in the install's deployment directory, so change into it first. If you manage an install with Argo CD, `kubectl apply` or Kustomize, follow the Helm instructions wherever your tool has none of its own.